**Do the business owners get anything out of Pacific Community Ventures' worker surveys, or is it all for PCV's own research?**

Owners get feedback too. The Claude case study says that Pacific Community Ventures (PCV), a community lender, used Claude to synthesize anonymized worker feedback for small business owners. Names are stripped out, and the responses are packaged into feedback loops meant to strengthen retention and job satisfaction, in a form owners can act on. The case study describes this practice as often out of reach for small business owners, and most of those PCV serves lack the HR teams that larger companies rely on to hear from staff. It adds that workers tell an anonymous survey things they would never say to their boss.